**Telling host memory failures from GPU memory failures**

Two memory problems can stop a structure prediction job on Kubernetes, and they call for different responses. An out-of-memory error on the GPU appears in the log and is handled by shrinking batches or giving each predictor its own job. Exhausting the container's host memory allowance is handled by raising the memory limit, which matters most for alignment-based and diffusion-based predictors because they need more. The cluster troubleshooting table for Binder Gauntlet, in Anthropic's anthropics/life-sciences repository, ties this second case to the status `OOMKilled`.